A context window is measured in tokens, and a few conversions help in judging how much text a Claude model can hold. On the current tokenizer, introduced with Claude Opus 4.7, 1M tokens comes to about 555k words or 2.5M Unicode characters. Claude models from before that tokenizer fit more words in the same count, about 750k per 1M tokens. One further rule of thumb puts 200k tokens at roughly 150k words. All of these values are approximate.